A 403 from the Claude API while regenerating an organization webhook signing secret can be identified by reading `error.details.error_code` in the response body. Error handling for this beta endpoint, `POST /v1/organizations/webhooks/{webhook_endpoint_id}/regenerate_signing_secret`, should also allow for the general HTTP errors that any method can return. The specific code tied to HTTP status 403 on this call is `sandbox_egress_restricted`.